Voice memos from beekeepers become hive-inspection entries in a farm app, which has always ordered Claude Fable 5 to call its `log_inspection` tool. On Claude Fable 5.2 that request returns a 400 `invalid_request_error`, because forced `tool_choice` (`{type: "any"}` or `{type: "tool", ...}`) isn't supported.

The replacement has three pieces:

- Set `tool_choice` to `{type: "auto"}`.
- Name the tool explicitly in the `user` turn, for example "Record this memo with `log_inspection`."
- Set `strict: true` on the tool so the call matches its schema.

If the tool existed only to get schema-valid JSON, JSON outputs are the alternative. One exception applies: in an organization with customer-managed encryption keys, neither strict tool use nor JSON outputs is available for Claude Fable 5.2. Such an organization keeps `auto` and the instruction, omits `strict`, and validates the tool input in its own code.